Oksana spent an afternoon adjusting address-rewriting options on her team's build machines, and nothing about how Claude fetched the repository changed. Her machines are runners in a Claude Code self-hosted environment, which runs cloud sessions inside your own network and is in public beta on Team and Enterprise plans.

The explanation is in her runner command. It includes `--use-anthropic-git-proxy`, which turns on the Anthropic git proxy (Anthropic-managed git). For a session Anthropic serves, the runner's clone and the session's fetches and pushes go through Anthropic. The URL rewrite flags `--git-host-rewrite` and `--git-ssh-rewrite` have no effect on a repository that the git proxy serves, so changing their values accomplishes nothing there. To confirm that a given session is served, Oksana can look for a `[runner:session]` log line containing `governed git ACTIVE`, which runners on Claude Code v2.1.267 or later write.